The parameters of `client.beta.sessions.create` go beyond the `agent` reference and `environment_id`. In the TypeScript SDK for Claude Managed Agents (beta), the call also accepts `async_tools: { type: "enabled" }`, a `title` string and a `resources` array, which can hold a GitHub repository to mount. The agent and the environment must already exist.

```typescript
const session = await client.beta.sessions.create({
  agent: { type: "agent", id: agent.id, version: agent.version },
  environment_id: environment.id,
  async_tools: { type: "enabled" },
  title: "Code review session",
  resources: [
    {
      type: "github_repository",
      url: "https://github.com/owner/repo",
      mount_path: "/workspace/repo",
      authorization_token: process.env.GITHUB_TOKEN,
      checkout: { type: "branch", name: "main" },
    },
  ],
});
```